Image Upscaler, a Claude marketplace plugin that enlarges images from a user's MegaScenes library to 2x or 4x, makes a claim about speed in its listing. The wording there is "The larger file is generated in seconds." This is the listing's own description of how quickly the upscaled image is produced, and it gives no more exact figure than seconds.